A developer on a payments team, Adaeze, asks Claude in Slack to call a Google service that deals in credentials. Every request comes back refused, even though the IAM roles look correct.

One cause to check sits in Claude Tag's Google Cloud connection. The **Block requests that mint new credentials** checkbox is selected by default when the identity is connected, and while it is selected, requests to a list of services that deal in credentials are refused entirely.

If Claude needs one of those refused services, the admin clears the checkbox and relies on IAM grants alone, so the roles must be limited to what Claude needs.

The block also has a gap that her admin should know about: on other services, tool calls to Google's Model Context Protocol (MCP) endpoints aren't checked, even with the checkbox selected.